Where a credential or repository is added decides how far Claude can use it in Slack. Something needed in every installation goes at the organization-wide level, something meant for all public channels of one Slack workspace goes at the workspace level, and extras for a single private channel go at the private channel level. Permissions and memory flow downward from each level to the next. This hierarchy governs Claude Tag, available to Team and Enterprise plans in beta.